Working through lessons, writing to a human teacher, starting a project and getting onboarded each have a component in one Claude marketplace plugin. In that order, the components are lesson-navigator, mentor-requests, project-starter and school-mentor. Guided sessions are covered by a fifth entry, which is also called school-mentor and is described as a patient AI-school mentor. All five entries belong to the plugin named AI School by MakeBox.